**Worked Example: A Product Edit Moving Through Reversia**

Suppose a merchant who uses Reversia, the Claude-based translation app for Shopify, rewrites a product description and its meta description. The steps below follow the setup that Anthropic's case study on Reversia described.

**Detection.** Reversia watches each merchant's store in real time. When content is created or updated, the platform detects the change and triggers a new Claude translation within 1 to 3 minutes. The merchant does not intervene.

**Infrastructure.** The pipeline runs on Google's Cloud Run, and Cloud Tasks manages the priority of jobs.

**Rule injection.** At translation time, Reversia's glossary system places the merchant's own rules directly into Claude's prompt context. The glossary is the core of the product, and it works through the prompt rather than through simple find-and-replace word matching.

**Translation.** Claude Sonnet 4.6, Reversia's primary translation model at the time of the case study, produces the new text. The meta description is covered, because Reversia has Claude handle content types that localization often leaves unaddressed. That list also includes metafields, metaobjects, SEO title tags, hreflang attributes, canonical URLs and internal cross-language linking. Every URL is preserved, so a shopper finds identical navigation whichever language is selected.

**Quality check.** Before publication, Claude Haiku 4.5 runs a secondary pass, applied to all translated content, and flags inconsistencies.

The model lineup was expected to change, since Reversia's team planned to upgrade to Opus 4.7.